RAG (Retrieval Augmented Generation) has shown three benefits in customer support use cases with Claude: increased accuracy, reduced response times and reduced API costs. The finding comes with a condition, as it applies to systems with extensive context requirements. RAG works by retrieving information relevant to the current query rather than placing all possible context in each prompt.